**Q: Where do I tell a federation rule which identity its tokens run as?**

In the `target` object of the Create Federation Rule request, sent to the Claude API at `POST /v1/organizations/federation_rules`. It names the service account that tokens minted through the rule act as:

```json
"target": {
  "service_account_id": "svac_01SDCCSbTxrXDpWc1phhtcfK",
  "type": "service_account"
}
```

Currently the target is always of type `service_account`, and `service_account_id` is that account's tagged ID, which begins with `svac_` in Anthropic's example. The account must already exist in the same organization, or the request is rejected with a 400 error. Workspace membership is not checked at creation, but token exchange is rejected unless the account belongs to the resolved workspace. It is implicitly a member of the default workspace.